Suppose an app streams a reply from the Claude Messages API and the connection drops halfway through. To notice, the app must catch the error that the interruption raises. One tempting signal is of no help, because the API sends it the moment the stream begins, ahead of the first word of text, and it already says 200 for success. An app that judges the outcome by that signal alone misses the interruption. The signal in question is the HTTP status.